A marketing coordinator at a small events company is tired of clicking through settings pages every time she needs a new attendee form. She would rather describe what she wants in ordinary sentences and have the form come out the other end, ready to share.

The Ninout connector in the Claude marketplace covers this. It is the official connector for Ninout, the platform behind Ask One, CREATIVE SURVEY, and Fan Fan Fan. Once it is added to Claude, she can design, build, publish, and analyze forms entirely through conversation, and no admin screen is required at any of those steps.

To start, she uses the "Add to Claude" button on the Ninout listing. She also needs an account for one of the three Ninout services and a contract for the Ninout MCP option. After that, the work happens in chat.